Test and train splits play separate parts when improvement of a Claude-powered app slows down. The test split tells when to pause: its score has stayed inside the noise band for two or three rounds running, although the edits were ones that ought to have worked. The train split supplies what gets examined, since each of its remaining failures is assigned a root cause. In `/claude-api hillclimb`, the round that this signal starts, and that replaces a content edit, is the categorization round.